**Compliance API and the Claude Enterprise seat type migration**

The Compliance API keeps working through the Claude Enterprise seat type migration, in which Anthropic retires Standard and Premium seats and replaces them with a single Claude Enterprise seat. Access to the Compliance API and all existing API keys continue to function afterward. The Compliance API does not reference seat types, so changing the seat labels from Standard or Premium to Claude Enterprise does not cause its keys to stop working.